A conversation drops to a fallback Claude model, comes back, and its original reasoning never reappears. A likely cause is a harness that deleted thinking blocks at the switch, or reassembled the history from each model's view of it. That cleanup duplicates work that the Claude API does by itself, since the API omits blocks that the current model cannot read, and it makes the loss permanent. The fix is to replay the stored history whole. The edit counts as a prefix break, reported as `predecessor_missing` when blocks were taken from the middle.